A customer who wants help clicks the "Get Support Help" button, and that click is what sets co-browsing in motion in the Zoom plugin's guide to customer support co-browsing (anthropics/knowledge-work-plugins). The page sends a POST request to `/cobrowse-token`, the developer's token endpoint, including the case ID and `role: 1`, which identifies the caller as a customer. Once the token comes back, the page passes it to the `start` method of the stored Zoom Cobrowse SDK session, `sessionRef`:

```javascript
const { token } = await response.json();
sessionRef.start({ sdkToken: token });
```